**Skills and slash commands for Kubernetes work on Ankra**

Standing up a cluster, shipping a service and triaging a failure are three tasks that a Claude user can start with a slash command. Agent skills handle a wider set of subjects: security, troubleshooting, observability, secrets, CI/CD, GitOps, and clusters along with their stacks and Helm addons. Both the commands and the skills arrive with the Ankra plugin, listed in the Claude marketplace for building, shipping and operating Kubernetes with Ankra.